# Decision guide: which variable exposes which content in Claude Code traces

This guide applies to Claude Code's OpenTelemetry traces (beta) with detailed beta tracing active, meaning `ENABLE_BETA_TRACING_DETAILED=1` and `BETA_TRACING_ENDPOINT` are set. That mode is for debugging only, and interactive CLI sessions need an allowlisted organization. The attributes below are outside the stable span schema and are cut at 60 KB by default. Start from what you need to see, then set the matching gating variable.

**To see what the user typed**, set `OTEL_LOG_USER_PROMPTS` and read `new_context` on `claude_code.interaction`.

**To see what a model request added**, use the same variable and read `new_context` on `claude_code.llm_request`, where it holds the new user messages and tool results sent with that request. The text of any system reminders among those new messages is in `system_reminders`.

**To see what the model answered**, read `response.model_output` on `claude_code.llm_request`, again under `OTEL_LOG_USER_PROMPTS`.

**To see the system prompt**, choose between two attributes on `claude_code.llm_request`, both under `OTEL_LOG_USER_PROMPTS`. `system_prompt_preview` gives the first 500 characters of the complete prompt. `user_system_prompt` gives only the text you supplied through the `systemPrompt` SDK option or the `--system-prompt` and `--append-system-prompt` flags, and it appears once per session, not on every request.

**To see what a tool was given**, set `OTEL_LOG_TOOL_DETAILS` and read `tool_input`, the serialized input, on `claude_code.tool`.

**To see what a tool returned**, set `OTEL_LOG_TOOL_CONTENT` and read `new_context` on `claude_code.tool`. It is absent for `REPL` and `Poll`, the tools that run Code Mode code and return its output.

Seeing both the input and the result of one tool call takes both tool variables.